Staying at `low` or `medium` effort while improving Claude Sonnet 5.5's accuracy on multistep tasks with structured JSON output is possible, though it costs a larger rise in output tokens and doesn't reach the accuracy of `high`. The same change at `high` is cheaper: a modest token increase brings results close to `xhigh`. It requires adaptive thinking and works by getting the model to think first more often. End the system prompt with:

```text
Think the problem through before you answer.
```